**Briefing: Intake Mistakes the payroll-prep Skill Guards Against**

Several instructions in the payroll-prep skill, part of Anthropic's Small Business plugin, target errors that can produce a wrong paycheck. This briefing groups them by where they arise.

*Pay frequency.* The skill says biweekly and semimonthly are mixed up constantly. Semimonthly means the 15th and the last day, for 24 runs a year, while biweekly means every two weeks, for 26. An owner who says "twice a month" when the last period covered the 1st through the 14th should be asked which one applies.

*Roster gaps.* Claude is told to flag anyone who was paid last period and is absent now, since the cause is either a termination nobody recorded or a missing timesheet. A new name with no hire record is also flagged, and a person who is not on the roster is never paid.

*QuickBooks Payroll.* Three traps are named. The employee roster arrives in pages, and every page must be read before totaling, because a partial roster silently shorts whoever fell off the end. A single employee can carry many pay rates, most of them at zero hours, so the total comes from the rate that has hours against it and not from the first one returned. Employment status and the active flag are separate fields: someone flagged active may still be not-on-payroll or on paid leave, so both are read before anyone is included.

*Uploaded sheets.* Claude is to ask which break convention a sheet follows. If lunch is already netted out and the sheet is processed as though it were not, everyone loses half an hour a day. The skill describes this question as preventing the most common upload error.